Deploying an internal recipe-costing assistant for a restaurant group, a developer reaches the step that asks for a secret so his servers can dial out to Anthropic. He skipped programmatic access when creating his MCP tunnel, so he has to fetch that secret by hand.

The value he needs is the tunnel token. MCP tunnels (in research preview on Claude Platform) carry traffic to MCP servers in a private network, and the tunnel stack, the software he runs inside that network, dials in with this token.

In the Claude Console he opens the tunnel's detail page and clicks the eye icon, labeled **Show token**, in the **Connection** section. That fetches the token. He then uses the copy icon and pastes the value into the tunnel stack's secret store. Each reveal is recorded in the organization's Compliance API activity log, and so is every rotation of the token.